Asked to draw up criteria for comparing AI vendors, a procurement analyst at an agency network looks for what another creative business weighed in its decision. Anthropic's case study on TRY, the Norwegian advertising and marketing group, lays out the reasoning. TRY evaluated several AI solutions and selected Claude Enterprise. Output quality and reliability stood out: TRY found Claude's responses more nuanced, creative and trustworthy for client-facing work than those of the other models it tested. Enterprise-grade security was also essential, because TRY handles confidential client information. A further factor was adaptability across diverse use cases, which meant Claude could serve multiple departments with different creative and strategic needs. The quality comparison is TRY's judgment from its own testing, as reported by Anthropic.